`journal-entry` and `journal-entry-prep` are the two journal entry skills in the Finance plugin for Claude, and both prepare entries with proper debits and credits. `journal-entry` adds supporting detail and is used for month-end accruals (AP, meaning accounts payable, plus payroll and prepaid), depreciation or amortization, and revenue recognition. `journal-entry-prep` adds supporting documentation for month-end close and is used for items such as accruals, prepaid amortization, fixed asset depreciation and payroll entries.